Ramp is a financial operations platform that helps businesses control spend and automate manual work. Its spend management solutions enable merchant-level restrictions, automated approval workflows and streamlined expense processing. Anthropic's customer story about Ramp's use of Claude Code describes the company as known for an engineering-first approach and as having a reputation for development velocity, shipping new features almost every other day.